**Anthropic API key: steps, start to finish?**

*Short version, please.*

There are four steps, all in the Claude Console:

1. Sign in to the Claude Console, or create an account if you have none.
2. Open the Billing page and check your credit. Add some if there is none, because requests fail without it.
3. Open the API keys page, click Create key, and fill in the dialog. Its fields can include Name, Expires, Linked account, and Scope, depending on your organization and role.
4. Copy the key right away. The Console shows the full key only once, and a lost key has to be replaced with a new one.